Finding out which hook command timed out became possible from two places in Claude Code 2.1.280: the debug log and the timeout notice for UserPromptSubmit hooks now both name the command. For telemetry on how large hook outputs are and how many oversized outputs were saved to a file, the release added those values to an OpenTelemetry event called `hook_execution_complete`.